At quarter's end, a finance director at a manufacturing firm counts the separate AI purchases on his books. His firm has already committed to spending with Anthropic, and he wonders whether that money can cover some of the other tools that departments keep requesting.

It can, when those tools are offered on the Claude Marketplace. The Marketplace features Claude-powered tools for enterprise customers, and it lets organizations use some of their existing Anthropic commitment to purchase solutions from Anthropic's customers. The stated aims match his problem: to simplify procurement and to consolidate AI spend.

Two limits matter for his planning. The arrangement applies to an existing commitment, and it covers some of that commitment. To start using it, he talks to the firm's Anthropic account team.